# Questions about a negative `Δ` in `claude plugin eval`

In Claude Code's plugin evals, `Δ` is a case's score with the plugin loaded minus its score without the plugin.

**My skill fired, yet `Δ` is below zero. Is the plugin hurting the answers?**

Suspect the judge first. When the case's `tool_used: Skill` grader passes and `Δ` is still negative, a small judge model may be failing a correct answer because its formatting differs from what the rubric describes.

**What should I do about it?**

Run the suite again with a different judge, and tighten the rubric so that formatting can't decide the verdict:

```bash
claude plugin eval . --judge-model sonnet
```

**Which judge was I using before?**

Without `--judge-model`, the `llm` and `baseline` graders use the model Claude Code uses for background tasks. The flag takes `sonnet` or a full model ID.

**Shouldn't the passing skill grader have raised `Δ`?**

Normally it doesn't count. "The skill was invoked" can never be true without the plugin, so scoring it would push the without-plugin score toward zero and inflate the difference. In a two-arm run the grader is reported with `scored: false`, left out of both scores, and shown for the with-plugin runs as a pass/fail indicator. It is scored if you set `arm: both` on it, or if every grader in the case would otherwise be excluded.

**Why keep a grader that isn't scored?**

It covers the steps Claude took. Paired with a grader on the result, such as the final message or a produced file, it lets you see two separate things: whether the answer was right, and whether your plugin produced it.